**Recovering from "Issuer mismatch in authorization response" in Claude Code**

For `Issuer mismatch in authorization response`, the first step in Claude Code is to try the MCP server's OAuth sign-in again from `/mcp`. A repeat of the error should go to the server operator, since the fix is on the server side. The authorization server has to return, in the redirect's `iss` parameter, the same issuer that it advertises in its OAuth metadata.